**Why the chat can stall after analysts are dispatched**

Silence from the head of research following a dispatch means its tool call is still waiting for an answer. Until the server sends back a `user.custom_tool_result`, the session sits idle at `requires_action`. Answering is the orchestrator's job, so it depends on the dev server having kept running and on the handler code having been written. A server restart looks again for dispatches left unanswered. In Anthropic's Research Desk workshop for Claude Managed Agents, the handler to implement is the stub marked `TODO(workshop-7)`.